**Reviewing a latency proposal for our Claude API pipeline. It names only three changes. Should I send it back as incomplete?**

Not for its length. Most latency levers won't earn a place on a given Claude API workload, so a short list with reasons beats a complete one. Check instead that each lever matches the workload's shape, meaning where the wait actually is. Prompt caching fits a long prompt read again on every call, though on a short prompt the gain in seconds can be too small to see. Running independent read-only tool calls concurrently fits slow tools between calls, but not tools with side effects or an order. Also confirm that a paid lever that fits was kept and marked as costing more, not hidden.